The `system` field of a Claude Messages API request can be passed as an array of text blocks, and a block in that array can hold a `cache_control` marker for prompt caching. This form is how a large shared system prompt is cached over raw HTTP, as in the following cURL request:

```bash
curl https://api.anthropic.com/v1/messages \
  -H "Content-Type: application/json" \
  -H "x-api-key: $ANTHROPIC_API_KEY" \
  -H "anthropic-version: 2026-10-21" \
  -d '{
    "model": "claude-opus-5-6",
    "max_tokens": 16000,
    "system": [
      {"type": "text", "text": "<large shared prompt...>", "cache_control": {"type": "ephemeral"}}
    ],
    "messages": [{"role": "user", "content": "Summarize the key points"}]
  }'
```